A developmental biologist working in mice has borrowed a command from a colleague who studies human tissue, and she needs to know which settings to revisit. The nf-core/atacseq 2.1.2 reference in the bio-research plugin (anthropics/knowledge-work-plugins) describes three that matter to her.

`--genome` has no default, and the listed values are `GRCh38`, `GRCh37` and `mm10`. `--read_length` is the read length for optimizing MACS2, the tool that calls peaks, and it defaults to 50. `--narrow_peak` defaults to true, which gives narrow peaks; setting it to false gives broad peaks.

For mouse data with 50-base reads and broad peaks, she would run:

```bash
nextflow run nf-core/atacseq -r 2.1.2 -profile docker \
    --input samplesheet.csv --outdir results --genome mm10 --read_length 50 --narrow_peak false
```